At a regional water utility, an engineer named Halvard wants his reporting agent to be able to write out a multi-step program for a large job and run it. A colleague building a simple question-answering agent wants to rule that out.

Both use the same setting in the Claude Managed Agents beta Agents API: `BetaManagedAgentsMultiagentWorkflowsParams`, the multiagent workflows setting. It controls whether an agent can start workflow runs, where each run follows a plan, a program that the agent writes.

Halvard's agent gets the enabled form, which lets it start workflow runs:

```json
{"type": "enabled"}
```

His colleague's agent gets the disabled form, under which it cannot start them:

```json
{"type": "disabled"}
```

The enabled form also accepts two optional fields, `inline_agents` and `predefined_agents`, which govern the agents that a plan can use.